**Computer use tool versions are checked per model**

The computer use tool comes in versioned types such as `computer_20251124`, and a Claude model accepts only some of them. Any other version produces a 400 error, and including that version's beta header doesn't change the result. With Claude Opus 5.5 on the Claude API, the `invalid_request_error` message begins:

```text
'claude-opus-5-5' does not support tool types: computer_20251124.
```

The request has to use a version that the model accepts.